To catch deletions in Anthropic's access records, a developer at an inventory management startup only checks that the entry count never drops. A swapped entry would leave the count unchanged.

The Access Transparency transparency log (beta, read through the Compliance API) supports a real append-only proof. A checkpoint is a signed statement committing to every entry through a Merkle tree root hash. After checking the new checkpoint's origin line and signatures, the verifier compares its tree size with the size saved on the last run:

* If the new size is smaller, verification fails.
* If the sizes are equal, the root hashes must match.
* If the new size is larger, the verifier checks the RFC 9162 consistency proof from the saved size and root hash to the new size and root hash.

The consistency proof response supplies both the proof and the latest checkpoint.